**What's the right way to wire the Managed Agents session tool runner and my own stream loop together in TypeScript so both get cleaned up?**

Run them under `Promise.all`, abort the runner when your loop ends, and use an `AbortController` for your loop's requests:

```typescript
// runTests is a tool defined with betaZodTool
const runner = client.beta.sessions.events.toolRunner(session.id, { tools: [runTests], maxIdleMs: 0 });
async function runTools() {
  for await (const call of runner) if (call.isError) console.error(`${call.name} failed`);
}
const stop = new AbortController();
try {
  await Promise.all([runTools(), followSession(stop.signal).finally(() => runner.abort())]);
} finally {
  stop.abort();
}
```

`followSession` is your event loop. You write it, and it sends the `user.message` and passes the signal to its requests. The runner stops when `followSession` returns, and a stream can fail or end early without an error, so `followSession` must reconnect until the turn is over.